When someone supplies MIDI notes and asks for an instrumental arrangement of them, the Music Generator plugin for Claude has a component intended for that situation. It instructs Claude to create the finished file with MegaScenes and then to give the person the file's link. That component, listed among the plugin's contents in the Claude marketplace, is named `midi-arrangement-megascenes`.